Contract lifecycle systems, research platforms, document management and e-discovery are the kinds of legal software that Anthropic names when it describes what Claude can now connect to. A legal team that already depends on such tools is linked to them through Claude's legal MCP connectors. Anthropic's Claude changelog puts the number of these new connectors at more than 20.